`anthropic-version` is an optional string header on Get Chat Project Usage, the beta Claude API endpoint at `GET /v1/organizations/analytics/apps/chat/projects` that reports per-project activity. The example request includes it even though it is optional, with the value `2026-10-21`:

```bash
-H 'anthropic-version: 2026-10-21'
```

The endpoint is available to organizations on a Claude Enterprise plan and requires an API key with the `read:analytics` scope.